Where a chat takes place decides which data rule covers it. Anything shared with Claude outside the Personal Finance hub falls under the user's privacy settings. Inside the hub, according to Anthropic's November 5, 2026 announcement, conversations are not used for training Anthropic's models. The hub is part of Personal Finance in Claude, the feature for asking about connected bank and card accounts.